Amazon Bedrock, Amazon Bedrock (bedrock-runtime) and Claude Platform on AWS all support, at stable status, the Anthropic SDK hook that intercepts and modifies requests and responses. The same status holds for both forms of Claude Models on Google Cloud, Anthropic managed and Google managed, and also for Microsoft Foundry and the Claude API itself. The feature that is stable across these seven platforms is SDK middleware.